Defining validators and mutators, hooks on lifecycle events, and chain execution that is aware of trust boundaries is the job of a specification proposal that the Model Context Protocol (MCP) Interceptors Working Group wants to see accepted. Validators check context and answer pass or fail, mutators change context payloads, and the two together form the interceptor primitive. Acceptance of such a proposal, called a SEP, counts as one measure of the group's success under its 2026-04-21 charter. The matching work item is SEP-1763: Interceptors, which that charter showed as a Draft.